A desktop app developer cannot list in advance every site a confined command may need. She would like to prompt the user whenever an unlisted site comes up.

The Anthropic Sandbox Runtime offers an ask callback for this. The optional second argument to `SandboxManager.initialize` is a `SandboxAskCallback`, which receives `{ host, port }`:

```typescript
await SandboxManager.initialize(config, async ({ host, port }) => {
  if (await userApproves(host, port)) return true
  return false
})
```

Here `userApproves` stands for her own prompt. The callback is asked only about a destination that nothing else decided: neither `network.deniedDomains`, nor `network.allowedDomains`, nor a per-command allow list (a list registered for one invocation). It is never asked under `network.strictAllowlist`, so that setting rules out her prompt. Without a callback, an undecided destination is denied.